Some groups in a Claude Enterprise organization can have a connector while another group goes without it. An Engineering group might have the ticket tracker connector, for instance, while a member in a different group doesn't. The difference comes from whether each group's role includes that connector, a choice made by an Owner or Primary Owner. Of the three gates that control connector access, this one is the role gate.